Sofia is scheduling an overnight job that has Claude write a short situating note for each chunk of her company's policy handbooks. To spread the load, she planned to handle one chunk per handbook every quarter of an hour, and she wonders whether the savings on repeated text will survive those gaps.

Her job builds Contextual Embeddings, where each chunk is embedded with Claude's description of its place in the document. The technique relies on prompt caching in the Claude API to avoid paying full price for the document with every chunk. In the Claude Cookbook contextual retrieval guide (September 13, 2024), the cache holding the full document lasts 5 minutes, which the guide calls plenty of time to process all chunks in a document.

Fifteen-minute gaps exceed that window. Sofia should run all chunks of one handbook back to back and then move to the next handbook.